Structural fields on a Claude Managed Agents vault credential (beta) are the ones that cannot be edited once the credential exists. There are four: `mcp_server_url`, `secret_name`, `token_endpoint` and `client_id`. The first is the key for MCP credentials and the second is the key for environment variable credentials. A different value for any of the four requires archiving the existing credential and creating a new one. Archiving frees the credential's key for the replacement.